**Q: The Claude Code mod declarations file, `claude-code.d.ts`, is hard to navigate. Any search tricks?**

Each kind of name has its own search form:

- **Event**: the name in quotes, such as `'tool.call'`. That entry names the type holding the event's fields, so search for that type next.
- **A hook's `next` argument**: `type Next<`.
- **Mods API method**: the namespace, a colon, and a brace. For `$.fs.write`, search `fs: {`, and the namespace's methods follow.
- **Render site props**: the site's name and a colon, such as `AbovePrompt:`.
- **Element props**: the element's name plus `Props`, such as `ButtonProps`.

When your browser's search misses a name on the GitHub page, open the raw version of the file and search there.